**Test session won't run commands after the `v1beta1` sandbox move. Self-hosted Claude Managed Agents, GKE, release upgrade also half done. Where do I look?**

The half-done upgrade comes first. When the move to the Agent Sandbox `v1beta1` API overlaps with an upgrade of self-hosted Claude Managed Agents, finish the "Start the new release" part of that upgrade before you test anything. That includes running its `helm upgrade` for any sandbox chart that you neither switched nor reinstalled during the migration.

After that, test again with one new session and one older session. If either still can't run a command, read the log of the dispatcher, the component that polls the server for work and gives each session its sandbox pod:

```bash
kubectl -n cma logs deployment/cma-dispatcher
```